Confusion, errors when invoking tools, and trouble with documentation and automation could all follow from inconsistent tool names in the Model Context Protocol (MCP). The inconsistency arose because MCP had no standardized naming format, which left implementations to pick their own separators, casing and character sets. This gap was the motivation for SEP-986, "Specify Format for Tool Names", a proposal created on 2025-07-16. Later protocol changes are not reflected in it, so present requirements come from the current specification and its changelog.